**Mock interview: streaming a Claude tool call**

*Interviewer:* How do you stream a Messages API request that includes a tool, using the Anthropic Python SDK?

*Candidate:* I use the ordinary streaming helper and pass the tool list to it.

```python
import anthropic

client = anthropic.Anthropic()

tools = [{
    "name": "get_weather",
    "description": "Get the current weather in a given location",
    "input_schema": {
        "type": "object",
        "properties": {"location": {"type": "string"}},
        "required": ["location"],
    },
}]

with client.messages.stream(
    model="claude-opus-5",
    max_tokens=1024,
    tools=tools,
    tool_choice={"type": "any"},
    messages=[{"role": "user", "content": "What is the weather like in San Francisco?"}],
) as stream:
    for text in stream.text_stream:
        print(text, end="", flush=True)
```

*Interviewer:* Describe a sample Claude Opus 5 response to a request like that.

*Candidate:* After `message_start`, index 0 is a `text` block. It starts, a `ping` goes by, `text_delta` events spell out a short lead-in, and the block stops. Index 1 is the `tool_use` block, with `input_json_delta` events between its start and stop. A `message_delta` then reports `"stop_reason":"tool_use"`, and `message_stop` ends the stream.

*Interviewer:* Here is one raw event. Would you parse its `partial_json` as JSON?

```json
{"type":"content_block_delta","index":1,"delta":{"type":"input_json_delta","partial_json":" Francisc"}}
```

*Candidate:* Not alone. That fragment is part of a word, and fragments can also be empty. I append each `partial_json` string, in arrival order, to a buffer for its `index`. Joined, the pieces for index 1 read `{"location": "San Francisco, CA"}`.

*Interviewer:* When do you execute the tool?

*Candidate:* Only once the stop reason is `tool_use`.